Tomás runs a platform team whose services already send traces to a shared observability backend, but the Python service that calls Claude shows up there with nothing for its model requests. The `anthropic` Python SDK emits OpenTelemetry spans (beta) into the global tracer provider, so he needs an exporter that speaks OTLP, the OpenTelemetry Protocol. After installing `opentelemetry-sdk` and `opentelemetry-exporter-otlp-proto-http`, he adds one processor:

```python
from opentelemetry.exporter.otlp.proto.http.trace_exporter import OTLPSpanExporter
from opentelemetry.sdk.trace.export import BatchSpanProcessor

provider.add_span_processor(BatchSpanProcessor(OTLPSpanExporter()))
trace.set_tracer_provider(provider)
```

`OTLPSpanExporter()` is called with no arguments because it reads its settings from the environment. `OTEL_EXPORTER_OTLP_ENDPOINT` holds the backend's address, and `OTEL_EXPORTER_OTLP_HEADERS` holds headers such as the backend's auth header.